Worried about leftovers, the developer of a library catalog assistant wrote a function that deletes Claude's old reasoning from the history before each patron's follow-up question. One bug in it erased a search call too.

On Claude Haiku 4.5, that function is unnecessary. The model keeps only the turn in progress by default, so once a user message arrives that isn't a tool result, the Claude API processes the request as if the earlier thinking blocks (the reasoning parts of past responses) were never there. Nothing else moves: the `tool_use` calls, the `tool_result` content and the text answers stay in place. Stripped blocks use no context window and aren't billed, though prompt cache hits on the messages end at the first stripped block.

The same default applies to Claude Sonnet 4.5, Claude Opus 4.1, Claude Opus 4 and Claude Sonnet 4 on platforms that still serve them.